A mobile developer at a language tutoring startup has been asked to add live video lessons to a React Native app. She wants to know where the video library gets started and how her screens reach its features.

The Zoom plugin, a partner-built Claude plugin in Anthropic's knowledge-work-plugins GitHub repository, covers this in its notes on the Zoom Video SDK React Native wrapper. It describes the wrapper as built on a provider/context pattern plus helper objects.

Two names carry that design. `ZoomVideoSdkProvider` is the provider, and it bootstraps the SDK lifecycle. `useZoom()`, or the handler, exposes the helper modules, which cover areas such as session, audio and video. Her first question is therefore answered by `ZoomVideoSdkProvider`, and her second by `useZoom()` or the handler.